**Employees and Payroll Teams: Two Audiences of the isolved People Cloud Connector**

The Claude marketplace listing for the isolved People Cloud connector addresses two groups of users, and it describes different features for each.

| | Employees | Payroll teams |
|---|---|---|
| Subject of the work | Time off, pay history and withholding | Payroll runs |
| What is shown or analyzed | Time off balances, pay history with full earnings and deduction detail, and withholding in plain language | Every payroll run, analyzed in real time by a feature called The Guardian |
| Action described | Employees submit time off requests | The Guardian flags potential errors before the run closes and prepares fixes |
| Approval stated in the listing | The listing names no approval step here | Fixes go to an administrator for approval |

The payroll side carries an explicit limit. According to the listing, The Guardian prepares fixes but does not put them into effect alone: "Nothing commits without sign-off." Its flags concern potential errors, and they are raised while the run is still open.

Two conditions apply to the connector as a whole. It authenticates via OAuth, an authorization standard, and it only accesses data that the user's role is authorized to see. In addition, its capabilities vary with the organization's isolved configuration and enabled services. For that reason, the features in the table may not be the same at every organization that uses isolved, whether the user is an employee checking a balance or a member of a payroll team.